Gabe, a line cook, connected his bank to Claude to see where his paychecks go. The account appears, but no purchases are listed under it.

What to do in Personal Finance, Claude's beta for Pro, Max, and Ultra plans in the US, depends on how long it has been and what the bank shows. A newly linked bank can take a few minutes to sync, so at first he just waits. If the bank asks for a new sign-in, he selects "Sign in again." If a day has passed since linking and nothing has loaded, he can either wait for the bank or link it again. Should Claude ask what to do with the existing link, he chooses "Switch to the new link," which replaces the old sign-in and reads only the accounts he shares this time.